**User profile counts under EFS**

The number of user profiles a company needs for Enterprise Frontier Safeguards (EFS) follows from how each offering is classified. With a promptable offering, every end customer (one of the company's own customers) uses a single profile, or two if that customer serves Claude to its own customers. A non-promptable offering on Claude Platform works differently: one profile marked as non-promptable can cover all of its end customers, apart from those who must be eligible. Each customer in that last group gets a separate profile.